**Code review notes: a sync job for Claude Tag Bundle domain entries**

*Context: the job calls the Claude Tag API (beta, Claude Enterprise only) to create domain entries and credentials in a Bundle. A domain entry is a rule with a `match` and an `action`. The job has a Go version and a Rust version.*

**Comment 1: duplicate check.** The job compares host lists position by position to decide whether an entry is new. The API ignores the order of the lists in `match`. Two entries with the same values in a different order and the same `action` count as duplicates, and the create call fails with `domain_already_exists`, status `409`. Make the comparison order-independent.

**Comment 2: field names.** Shared notes for the two versions refer to `match` throughout. In the Go SDK, as in C#, the fields are `Match` and `Action`. Rust calls the first one `request_match`. Please correct the notes per language.

**Comment 3: a `409` on create aborts the run.** When adding an entry returns `domain_already_exists`, the Bundle already holds an entry with the same effect. Record the ID from `error.details.domain_id`, use that entry, and continue with the next item.

**Comment 4: a `503` on credential creation is marked as a permanent failure.** With the code `create_outcome_unknown`, the API is saying that it couldn't confirm whether the credential was added. It may be stored already, or it may not be. The right response is to resend the same request, which won't produce a duplicate credential. Dropping the item, as the job does now, can leave the Bundle without it.